**Non-interactive runs and per-session tool lists in Claude Desktop**

Claude Desktop's Code tab only works interactively, so scripted or automated use of Claude Code belongs in the CLI. That is why nothing in the app matches `--print` or `--output-format`. Allowing or blocking tools for a single session has no matching control in Desktop either. Tool access there is still subject to the permission rules in settings files, while the per-session flags `--allowedTools` and `--disallowedTools` remain features of the Claude Code CLI.